**`engagementId` as the key for state**

`engagementId` is the identifier by which a Zoom Contact Center integration should track its state, according to the Contact Center Web 5-Minute Preflight Runbook in the partner-built Zoom plugin (Anthropic's knowledge-work-plugins repository). The runbook's wording is "Track state by `engagementId`; do not assume single engagement forever." It also advises keeping service and channel state isolated for each active engagement, and handling context-switch events without losing draft or chat workflow state.